# How to Earn Scientists' Trust in an AI Rollout

These steps follow Anthropic's Enterprise AI Transformation Guide for Life Sciences. The guide says that bench scientists, bioinformaticians and regulatory specialists will ultimately decide whether AI tools succeed or fail, which is why it counts them among the stakeholders whose support must be secured.

**1. Listen before promoting anything.** The most successful rollouts, according to the guide, begin with listening rather than technology evangelism. It suggests three questions:

- "Where do your scientists lose time to manual assembly work?"
- "Which workflows feel broken?"
- "What keeps regulatory teams compiling submissions late into the night?"

Beginning from these pain points builds trust and makes sure the strategy addresses real needs. Scientists who see AI aimed at their daily frustrations become advocates rather than skeptics.

**2. Treat doubt as legitimate.** These professionals have used many tools that promised easier work and delivered extra burden. Anthropic says that history deserves a direct response.

**3. Give that response in five parts.**

- Acknowledge past technology disappointments rather than ignoring them.
- Commit to measuring actual impact on scientific workflows, not just technical metrics.
- Offer scientists clear ways to give feedback and shape the rollout.
- Commit to sunsetting applications that don't deliver.
- State plainly that AI enhances scientific judgment and does not replace it.

**4. Name the difficulties early.** The guide holds that honest engagement builds credibility, and that scientists respect a leader who flags the hard parts at the start more than one who overpromises.